The `audit-xls` skill, part of the earnings-reviewer plugin in Anthropic's anthropics/financial-services repository, gives a bug list for merger models that applies during a model-scope audit. It includes accretion/dilution calculated on the wrong share count (pre- vs post-deal), synergies not phased in, purchase price allocation that doesn't balance, foregone interest on cash not included, and transaction fees missing from sources & uses.